How recently a person signed in to Claude is something an app can find out when it uses the beta feature signing in with Claude. Triggering a new sign-in through request parameters is a different matter: neither `max_age` nor `prompt=login` causes one. The time of the person's last sign-in is available in a claim named `auth_time`.